Oak National Academy is a publicly funded, independent body sponsored by the UK Department for Education. That is how its connector listing in the Claude marketplace describes the organisation. Oak provides free, fully sequenced teaching resources for England's national curriculum, and the Oak National Academy connector brings those resources into conversations with Claude.